Analyzing a financial instrument, running a complex calculation or getting market insight by asking in natural language are the uses claimed by a London Stock Exchange Group listing in the Claude marketplace. The listing says this works because institutional-grade market data, analytics and valuation tools are integrated straight into conversational AI workflows. The integration making that claim is the LSEG Connector.